# Design note: plugin counts in a fleet that spans Claude Code v2.1.246

**Goal.** Count the distinct third-party plugins loaded across a fleet, and show how many were set up by administrators, using Claude Code's OpenTelemetry event `claude_code.plugin_loaded`.

**Grouping key.** Use `plugin_id_hash`. Claude Code derives it deterministically from the plugin's name and marketplace and sends it only to the exporter you configure. Counting unique hashes gives the number of distinct third-party plugins without recording what they are called.

**First version boundary: synced plugins.** For a plugin synced from claude.ai, the marketplace part of the hash is the marketplace name that claude.ai reports for the plugin, or the word `synced` otherwise. Before v2.1.246, Claude Code didn't put the marketplace name that claude.ai reports into the hash. One synced plugin can therefore hash differently on either side of that version and be counted twice.

**Second version boundary: administrator installs.** The `enabled_via` attribute states how a plugin was enabled, with five values:

* `"default-enable"`
* `"org-policy"`
* `"admin-install"`
* `"seed-mount"`
* `"user-install"`

`"admin-install"` identifies a plugin that is set to required or auto-install in **Organization settings** on claude.ai. Claude Code versions before v2.1.246 labeled the same plugins `"user-install"` or `"seed-mount"`. In a mixed fleet, the `"admin-install"` total runs low and those two totals include administrator-set plugins.

**Decision.** Compute both figures from sessions on v2.1.246 or later, and report older sessions separately.